A contractor building an internal dashboard for a publishing house wants to show who belongs to the client's Anthropic organization. He knows the company's display name and is about to paste it into the URL to say which organization he means.

The Claude Compliance API's List organization users endpoint identifies the organization by its UUID instead. The route is `GET /v1/compliance/organizations/{org_uuid}/users`, and it has exactly one path parameter, `org_uuid`, a string that holds the organization UUID. The value belongs in the URL path itself, between `organizations/` and `/users`. With the UUID stored in a shell variable, the call reads:

```bash
curl https://api.anthropic.com/v1/compliance/organizations/$ORG_UUID/users \
    -H 'anthropic-version: 2026-10-21' \
    -H "Authorization: Bearer $ANTHROPIC_COMPLIANCE_API_KEY"
```

The response lists the current user members of the organization whose UUID he supplied.